**Vendored dependencies can push a plugin past its limits**

Copying a dependency tree into a plugin adds files and nesting. More than 5,000 files is over the cap (which Anthropic can raise), as is more than 200 MB of uncompressed content. Paths may run 12 levels deep, with the file name and any wrapping top-level folder each counted, and 472 characters long, wrapping folder included; file names stop at 255 characters. For uploads to the Plugins API in Claude Enterprise, a request body over 200 MB is answered with `413` rather than `400`, under the error type `request_too_large`.